**Directory group mappings and seat tiers in Claude for Government**

A directory group mapping links a group in the organization's directory to a seat tier in Claude for Government. If a user belongs to a group mapped to one tier and an owner moves them to a different tier with the **Seat tier** dropdown, the mapping puts the user back on the mapped tier. To make the move stick, change the mapping or the user's groups first.